Before adding a web scraping tool to her team's setup, an engineering lead wants two answers: what it connects to, and whether her developers must write an extractor for every common site themselves.

For Nimble, a web data plugin in the Claude marketplace, the connection goes to Nimble's cloud infrastructure, and it is made via MCP and the Nimble CLI, Nimble's command-line tool. On the second question, the plugin ships with pre-built agents covering 50+ popular websites. These agents perform structured data extraction out of the box, so for a site among those covered, her developers have an extractor available from the start. For other recurring needs, the plugin's Agent Builder skill creates reusable extraction agents.